Two days after sending an appeal for volunteers, the director of an animal shelter asks a simple question: how did it do? She has no background in marketing reports and wants an answer she can repeat to her board. If the campaign ran in GoHighLevel, the check-email-results skill in the Email Marketing for GoHighLevel plugin is meant for this question. It reads the results of an email campaign in plain words and covers five measures: opens, clicks, unsubscribes, spam reports and bounces. It also says what to do next. The skill's description on the Claude marketplace listing says to use it when someone asks "how did our newsletter do" or how many opened, which matches the way the director phrased her request.